**Cheap sub-tasks for a localization agent**

Translating a mobile app's marketing copy takes judgment, while checking that 900 strings fit their character limits is routine. A localization agent on the Claude API does both, and its developer flips the conversation to a cheaper model for the checks, then back again. Switching models mid-session invalidates the prompt cache, so the stored prefix of the conversation is lost.

A subagent avoids that. The main loop spawns a separate agent on the cheaper model, gives it the length checks as a sub-task, and itself stays on one model from start to finish. Its cache is never hit by a model switch.

If the team builds on Managed Agents, the cheaper subagent is set up as an entry in the `multiagent` roster.